Phrasing a request to Claude as an instruction rather than a question, and opening it with an action verb like "Generate," "Write," or "Create," are both choices about the structure of the request. Claude Academy's course on Claude with Google Cloud's Vertex AI groups them under the principle of being "direct." The instruction "Identify three countries that use geothermal energy" follows this principle, while "What countries use it?" does not.